To add a plugin from Anthropic's marketplace to Claude Code, a user can either browse or type a command. Browsing happens under `/plugin > Discover`, where the plugin can be located. A user who already knows the plugin's name can substitute it for the placeholder in this line, which targets the `claude-plugins-official` marketplace:

```
/plugin install {plugin-name}@claude-plugins-official
```